Skills over MCP lets an MCP server provide Claude with more than tools. Once a user connects the server, it can also give Claude skills, which the Claude changelog describes as "the instructions for doing a task well." The skills arrive alongside the server's tools, so one connection can carry both the tools and the guidance on carrying out a task.